The secrets vault at a hotel group already holds one Anthropic key, so a platform engineer plugs it into a new tool that downloads claude.ai project attachments. The server refuses the request with 403 Forbidden. The key begins with `sk-ant-admin01-`, which marks it as an Admin API key.

The Compliance API chat, file, project and attachment endpoints are not available to Admin API keys. They depend on two scopes, `read:compliance_user_data` for retrieval and `delete:compliance_user_data` for the delete endpoints, and both scopes are granted only on Compliance Access Keys. Such a key is created in claude.ai and has the form `sk-ant-api01-...`.

The remedy is to provision a Compliance Access Key with the read scope and send it in the `x-api-key` header. These endpoints serve Claude Enterprise organizations only.